A trademark lawyer is covering for a colleague at a company that also files patents. A disclosure arrives for a fraud-scoring tool that is partly a business rule and partly a new way of processing data. She cannot tell which side of the line it falls on and does not want to guess.

The `/ip-legal:invention-intake` skill, part of the ip-legal plugin in Anthropic's claude-for-legal repository, does not guess either. On its § 101 screen, which asks whether an invention is an abstract idea, law of nature or natural phenomenon, it tells Claude to mark anything borderline 🟡 with this note:

> § 101 — route to specialist for Alice/Mayo analysis.

The skill's reason is that a non-specialist should not call a close § 101 question, and the skill describes itself as a first-pass screen by a non-specialist. The 🟡 appears in the memo's § 101 eligibility row.